At his last design review, Marcus got caught out: his proposal described the billing service the way he remembered it, and the code had since changed. His team also keeps its proposal template and review queue in Notion, which he updates by hand.

Two connectors help when he writes the next design doc in Claude Cowork. With the GitHub connector, Claude reads the relevant code and past architecture decision records (ADRs), so the proposal references the system as it actually is. With the Notion connector, which is optional for this workflow, Claude pulls the RFC (request for comments) template and publishes the draft into the design-review database. Marcus adds each connector separately, and he controls permissions and access.